Once Claude Haiku 5.5 has written the third field of a schema-constrained object, an optional second field that it passed over can no longer be added. Output moves forward through the schema in listed order, and being required doesn't move a field ahead of optional ones. The same holds for every Claude model numbered 5.5 or lower and for Claude Mythos Preview. This one-way, schema-order behavior is the property ordering rule of structured outputs on those models.